Protected Resource Metadata (PRM) keeps path-aware authorization server discovery working in Claude.ai. When a Model Context Protocol (MCP) server implements PRM and returns an `authorization_servers` value that includes a path, such as the example `https://auth.example.com/oauth/tenant42`, discovery proceeds from the URL that PRM provided. A draft announcement in Anthropic's anthropics/claude-ai-mcp repository, which removes the path-aware fallback for servers without PRM effective January 8, 2026, labels this setup as recommended.